**Looking up a single workspace member in the Claude API**

Fetching one particular member of a workspace takes two identifiers in the Claude API's beta organization endpoints: a workspace ID and a user ID. Both are placed in the path of a GET request, the workspace ID first and the user ID after `/members/`:

```
GET /v1/organizations/workspaces/{workspace_id}/members/{user_id}
```

The name given to this endpoint is Get Workspace Member.